A document identical to the one a person would get by filling in the form by hand is the stated result when Claude drafts through one particular marketplace plugin. Claude's part is limited to collecting information and choosing the template, while the document itself is always generated deterministically by the vendor's own engine. The vendor is Smarter Drafter, and this division of labor is how its listing describes the Smarter Drafter MCP workflow.